**The fallback chain stops at a busy model**

If the model next in line is overloaded or has hit its rate limit, the Claude API's server-side fallback beta doesn't move on to the entry after it. Take a `fallbacks` list with two entries whose first entry is overloaded: the second entry never runs, and the response is the refusal from the model that declined. The response still shows which model was unavailable, because the overloaded or rate-limited fallback model is named in `stop_details.recommended_model`.